**The `tunnel_id` path parameter**

`tunnel_id` is the one path parameter of the Archive Tunnel endpoint in the Claude API. It is a string holding the ID of the MCP tunnel to archive, in the form `tnl_...`, and it fills the placeholder in this path:

```
POST /v1/tunnels/{tunnel_id}/archive
```

Archival is irreversible. The endpoint is part of the Tunnels API, a research preview that requires the `anthropic-beta: mcp-tunnels-2026-06-22` header and may change without a deprecation period.